An audit tool at a shipping-container marketplace flags a channel that none of the team's scripts created. A colleague recalls saving one Claude option on it in the interface, an option the developer has never seen among the settings her code manages.

This is expected behavior under Claude Tag read-only mode. A Claude Tag setting that the Claude Tag API (beta, Claude Enterprise organizations only) doesn't manage is not locked. An organization owner can change it, and so can other people who are able to save it on a channel.

The save also explains the new entry. Saving an allowed setting on a channel can set that channel up as a side effect, which puts it in the API's list of channels. Her tool should count this kind of save as one ordinary cause of unfamiliar channels.